Halfway through revising a grant proposal with an AI assistant, a marine biologist has to leave to pick up his children. He wonders whether closing the panel beside his document means starting the discussion over in the morning.

In Claude for Microsoft 365, Anthropic's set of add-ins for Excel, PowerPoint, Word and Outlook, it does not. Conversations persist with each file. The biologist can close the Claude sidebar in Word, reopen it the next day, and pick up where he left off, since the conversation stays with that proposal. He also has a choice of how to continue: he can type on his keyboard or use his voice.